Tomás, a junior developer at a logistics firm, has been asked to get a spreadsheet-analysis bot running in Slack. His first attempt stopped on import errors because he guessed which packages he needed.

The Claude Cookbook's Slack data analyst bot for Claude Managed Agents (published April 8, 2026) is written in Python and installs five packages in one notebook cell. The Anthropic SDK must be version 2.0.0 or later:

```python
%pip install -q "anthropic>=2.0.0" python-dotenv slack_bolt requests markdown-to-mrkdwn
```

Two objects then do the talking. `Anthropic()` is the client for Claude, and `App` from `slack_bolt` (Bolt for Python, Slack's official app framework) is the Slack app, authenticated with the bot token:

```python
import os
from anthropic import Anthropic
from dotenv import load_dotenv
from slack_bolt import App

load_dotenv(override=True)
client = Anthropic()
app = App(token=os.environ["SLACK_BOT_TOKEN"])
```

`SLACK_BOT_TOKEN` holds the Bot User OAuth Token, which starts with `xoxb-`.